**Q: Is there a cap on how many hooks Claude Code skills can register? Is it counted per skill?**

There is a cap in Claude Code v2.1.304 or later, but it applies per source of skills, per session, rather than per skill. Your project, your personal skills folder, and each plugin count as separate sources, each with its own limit:

- The skills from one source can register at most 1,024 hooks.
- The matchers of those hooks can total at most 16,384 characters.

A matcher is the pattern that selects when a hook runs, such as `Bash`. One with several hooks under it counts once for each hook, so the 10-character matcher `Write|Edit` with three hooks uses 30 characters. A skill that goes past the limit runs without any of its frontmatter hooks.